**Q: Reviewing a pull request that turns thinking off for Claude Haiku 5.5 but leaves `block_binding` in the `thinking` object. Will the Claude API just ignore it?**

It won't. The Claude API rejects the whole request. Three fields are not allowed beside a `thinking` type of `"disabled"` or `"between_tools"`: `display`, `budget_tokens` and `block_binding`. Sending any of them returns a 400 `invalid_request_error` with this pattern:

```text
thinking.{type}.{field}: Extra inputs are not permitted
```

In this pull request, `{type}` would be `disabled` and `{field}` would be `block_binding`. Ask the author to drop the field so that only `type` remains:

```json
"thinking": {"type": "disabled"}
```

While you're reviewing, check the effort level too. Claude Haiku 5.5 takes `"disabled"` only at `high` effort or lower.